**Q: I assumed the tenant Config screen in Claude for Government had its own special set of options, different from what an organization sees. Do I need to learn two separate systems?**

You only need to learn one. In the Claude for Government admin portal, the Config page works the same way at the tenant level and at the organization level, and both levels offer the same list of settings. Any setting you find on an organization's Config page also appears on the tenant's, and the reverse holds too. The navigation matches as well: **Settings > Config** opens the tenant's page from the tenant view, and it opens an organization's page after a tenant administrator selects **Switch to org view** and chooses that organization.